**Navigation that never reaches your URL check**

When Claude sends `navigate` with `"back"`, `"forward"`, or `"reload"`, your URL-checking function isn't called. Nor is it called for a click or any other call besides `navigate`. It sees one thing, the address in a `navigate` request, and it can't stand in for network-level control such as container egress rules. These limits apply to the URL policy of the browser toolset, a beta feature of the Python SDK (option `url_policy`) and the TypeScript SDK (option `urlPolicy`).